**Q: I saw something called "Addepar MCP" in the Claude marketplace. What is it for?**

Addepar MCP is Addepar's connector for Claude, built on MCP (Model Context Protocol) and listed on the Claude marketplace. It brings portfolio data and intelligence from Addepar into Claude. The intended users are investment professionals, who can ask questions in plain language and receive answers grounded in their own firm's Addepar data. The listing sums up the purpose in one line: "Bring Addepar portfolio intelligence into Claude." Someone at a firm that uses Addepar would add the connector to Claude and then ask about client portfolios in ordinary sentences, with the answers drawing on the firm's Addepar records.